A developer who lists the files of a Claude Managed Agents (beta) session will see their own mounted inputs mixed in with what the agent produced, because `files.list` with `scope_id` returns both kinds. The way to pass over the inputs is to test each entry's `downloadable` field before fetching it and ignore the false ones. In the TypeScript SDK:

```ts
for await (const f of client.beta.files.list({
  scope_id: session.id,
  betas: ["managed-agents-2026-04-01"],
})) {
  if (f.downloadable) {
    const resp = await client.beta.files.download(f.id);
    const text = await resp.text();
  }
}
```